**Isn't registering a tool enough? I figured Claude Opus 4.8 would just use whatever I hand it, so my prompt never mentions the tools.**

Not always. Claude Opus 4.8 tends to favor reasoning over tool calls, so a tool that is available can go unused. One remedy is raising the effort parameter, the setting that trades token spend for capability. The other is the prompt: tell the model explicitly when and how to use its tools properly. Web search is a typical case. If Claude Opus 4.8 is not using your web search tools, clearly describe why it should search and how it should do so. Since your prompt currently says nothing about tools, writing that guidance is a direct change you can make.